ZDR, short for zero data retention, is available for the tool search tool on Claude Platform, with restrictions that apply to Covered Models. Anthropic runs this tool on the server side. On each call, the tool definitions included in the request are searched in memory, and nothing is stored once the response has been returned. The tool is what lets Claude 4.5 and later models discover definitions and load them on demand.